**My HTTP client gave up waiting on `auth.claude.com` while swapping a Linked billing authorization code for tokens. Do I have to throw that code away?**

Keep it and send it one more time. In Linked billing, a beta feature of Claude Platform OAuth, a code can be redeemed only once, yet a retry after a timeout does no harm. Two outcomes are possible. If your first attempt never reached `auth.claude.com`, the second one succeeds, provided the code is still within its 5-minute life. If the first attempt did arrive, the second gets `invalid_grant` and nothing changes on the connection. Retry promptly because of that 5-minute expiry. After an `invalid_grant`, your next step is to check whether the customer is linked.